"Revenue was A versus B, off by C%, driven by D" is the voice in which Anthropic's monthly financial review is written, and Alice Fong says month-over-month consistency in that voice matters as much as the numbers. She gets it by pointing Claude to the prior month's document. The review lives in a Google Doc with one tab per month and analyzes variances against forecast. After pasting in the relevant table from the financial model and linking supporting context, Fong has Claude Cowork draft the first pass, which she then edits.